**Q: Code lives on a cloud VM. Can Desktop's Code tab run there? What if my connection drops mid-task?**

It can. The **SSH** environment in the Code tab of Claude Desktop runs Claude on a remote machine that you connect to over SSH. Your own servers, cloud VMs and dev containers are all typical targets.

A dropped connection doesn't have to end the work, because a running task can keep going while Desktop is disconnected. There is a limit, though: with a Claude account, the task can stop when its sign-in expires. So don't count on an SSH task running indefinitely while you're away. When you save an SSH environment for reuse, you choose a connection and a folder on the remote machine.